**`content_block` in a `content_block_start` event**

The `content_block` field of a `content_block_start` stream event in the beta Claude Messages API holds one of 18 block kinds. They are text, thinking, redacted thinking, tool use, server tool use, web search result, web fetch result, advisor tool result, code execution result, bash code execution result, text editor code execution result, tool search result, MCP tool use, MCP tool result, container upload, compaction, fallback and MCP tool listing. MCP stands for the Model Context Protocol standard.